**Decision Guide: scVI or sysVI for Your Integration**

The sysVI reference in the scvi-tools skill of Anthropic's bio-research plugin recommends a model for each common integration scenario. sysVI (System Variational Inference) extends scVI, and a "system" here means a technology, study or lab whose effects need to be handled.

**Are your datasets different samples from the same technology?** Use standard scVI.

**Are you combining 10x v2 with 10x v3?** scVI is the recommendation, with the qualifier "usually."

**Do the datasets differ in sequencing depth?** Use scVI with covariates.

**Are you combining 10x with Smart-seq2?** Use sysVI.

**Are you integrating across studies, or building at atlas scale?** Both cases call for sysVI.

**Does your case fit none of these?** Check it against the three conditions that sysVI was extended to cover: very strong batch effects from different technologies, standard scVI over-correcting biological signal, or a need to pull system effects apart from biological variation.

**How strong is the system effect?** The reference also offers alternatives graded by strength. For moderate system effects, keep scVI and pass the system as a covariate:

```python
scvi.model.SCVI.setup_anndata(
    adata,
    layer="counts",
    batch_key="sample",
    categorical_covariate_keys=["system", "technology_version"]
)

model = scvi.model.SCVI(adata, n_latent=30)
model.train()
```

For very different systems, train one scVI model per dataset, save each latent space under `obsm["X_scVI"]`, and then align the spaces in an additional step with CCA or Harmony.